**The organization-wide installation setting and inheritance**

The organization-wide installation setting in the Claude Enterprise Plugins API is the value that controls use of an organization-owned plugin across the whole organization. Setting it stops the plugin from inheriting the default of its marketplace. The change can be undone: removing the organization-wide setting later returns the plugin to the marketplace default. Settings are written with `POST` and removed with `DELETE` on `/v1/organizations/plugins/{plugin_id}/installation_settings/{target}`.